**Q: AWS versus Google Cloud for Claude: which offerings use Claude Consumption Units? I had it filed as an AWS-only thing.**

It isn't limited to AWS. Two cloud offerings bill in Claude Consumption Units. The first is Claude Platform on AWS, where Claude Managed Agents charges for session tokens and session runtime are converted into Claude Consumption Units at the standard rate. The second is Claude Models on Google Cloud (Anthropic managed), which also bills usage in those units.

Keep Claude Platform on AWS separate from Amazon Bedrock in your notes. On Amazon Bedrock, AWS bills Claude Managed Agents usage, and Anthropic's published Managed Agents rates don't apply there.